Lena wrote a wrapper script that mints push tokens before each Claude Code session launches on her company's runners. Since she deployed it, sessions work well at first, and then every call starts failing about 30 minutes in.

In a Claude Code self-hosted environment (public beta, Team and Enterprise plans), the runner rotates the session's short-lived `CLAUDE_CODE_OAUTH_TOKEN` over the session's stdin. This failure pattern means the wrapper script has likely severed stdin, so token rotations can't reach the session.

To check, Lena searches the runner's log for `WARNING:` lines containing either of these strings:

```text
NOT delivered
reports that its stdin has closed
```

This check requires Claude Code v2.1.352 or later both on the runner and in the session. The wrapper needs to keep stdin and file descriptor 3 attached.